A couple planning for their first child know what they earn each month but cannot picture how it splits among rent, food, transport and savings. They wonder whether Claude has an add-on meant for a question like theirs.

Pagespool's Sankey Diagram Maker plugin, listed in the Claude marketplace, includes a component named sankey-diagram-maker whose description matches. It is for use "when someone wants to see where something comes from and where it goes, as a Sankey diagram or a flow chart of amounts", and a household budget from income to spending is one of its examples. A Sankey diagram draws each flow as a band as wide as its amount. With the plugin added, the couple would give Claude their income and spending numbers and get a diagram running from their pay to each expense.